Before someone cleaning up an AWS account deletes an old-looking KMS key, they should find out whether Claude depends on it. If the key protects Claude data and gets deleted, Anthropic has no way to recover that data. Nor can you take the key out of the Claude Platform workspace it was attached to, or out of the Claude Enterprise organization it was added to, and swapping in a different key isn't possible. This permanence is part of customer-managed encryption keys (CMEK) on both products.